**Design note: where Claude Code's `/diff` gets its data**

Claude Code's `/diff` command draws on two kinds of record, and several behaviors follow from which one a view uses.

*Git versus Claude's file edits.* `Current` is the working-tree view. The turn views, offered in both the diff panel (fullscreen rendering) and the diff dialog (classic renderer) once Claude has edited files, are built from Claude's file edits and not from git. A change that Claude makes by running a shell command therefore shows up only under `Current`.

*Submodules.* Among the changes that `/diff` reads from git, a submodule is one entry, and that entry appears only when the commit the submodule points to changes. Edits to files inside the submodule are not listed there.

*The comparison base.* In the diff panel, `Ctrl+X B` steps through three bases in order:

1. the changes from this session
2. your uncommitted changes as one list
3. everything since your branch split from the default branch

Claude Code stores the selection per repository, and the key can be rebound.

*Git operations in progress.* While a merge, rebase, cherry-pick or revert is unfinished, the panel holds on to the changes it last read from git. This keeps it from filling with the operation's incoming changes. The panel updates at its first refresh after the operation ends, for instance when Claude next edits a file.

The panel itself needs fullscreen rendering, a git repository, at least 110 terminal columns, and Claude Code v2.1.287 or later.